**Q: What is Factory, and what does it have to do with Claude?**

Factory is a company founded in 2023 whose stated mission is to bring autonomy to software engineering. It builds AI-powered systems that it calls "Droids," which automate labor-intensive tasks throughout the software development lifecycle. The connection to Claude is that Factory uses Claude to power those Droids, as Anthropic's customer case study on Factory describes. The case study, published under the Claude Platform, presents the Droids as autonomous systems that streamline software development for enterprises.